**Q: A coworker told me the Plugin Developer Toolkit has one command that takes you from an idea all the way through testing and docs. True?**

Your coworker is right. In the Plugin Developer Toolkit (`plugin-dev`), you run this slash command:

```
/plugin-dev:create-plugin
```

It starts an 8-phase guided workflow for building a Claude Code plugin. The workflow walks you through discovery, planning, design, implementation, validation, testing, and documentation. It opens with discovery and planning, moves on to designing and implementing the plugin, and includes both validation and testing as well as writing the documentation.